**Q: I heard the `claude-security` command has a full-screen mode, and that I can read the results in it without opening anything else. Is that right?**

Yes. Adding the `--tui` flag makes the `claude-security` command start a scan of your repository with the Claude Security plugin for Claude Code and display the scan's progress full screen in your terminal. Once the scan ends, the findings (the flaws that the scan's verifier agents confirmed) appear in that same view, and you read them there. The view is documented in `plugins/claude-security/TUI.md` in Anthropic's `anthropics/claude-plugins-official` GitHub repository.